**Getting caption text into a Windows app**

Before a Windows application can show or process caption text from a Zoom Video SDK session, two things happen. Transcription is first switched on with `startLiveTranscription()`, and captions then arrive through a callback named `onLiveTranscriptionMsgInfoReceived()`. Displaying or processing the text comes third and last. This enable, receive, display-or-process sequence is the transcription flow given in the "Live Transcription" example of the partner-built Zoom plugin, found in Anthropic's knowledge-work-plugins repository.